The data controls API (beta) on the Claude API has three prerequisites when it is used to set keys and buckets for Enterprise Frontier Safeguards (EFS, also in beta) on Google Cloud's Agent Platform:

* A Claude Console organization that isn't managed through a cloud provider
* Proof of ownership of each project that sends requests or holds a key or bucket
* Approval from Anthropic to set keys and buckets

The setup guide from the Anthropic account team explains how to meet them.